`planning-goals`, the skill for multi-item plans in the shopping agent of Anthropic's anthropics/commerce-agents repository, tells Claude: "Plan nothing around an out-of-stock item". The affected step is handled in one of two ways. It receives the in-stock option, or it carries a note that the item is unavailable, and in that case the plan's other steps go ahead.